**History managers and the prefix check: one has a condition**

Claude Code, claude.ai, Claude Managed Agents, and the Claude Agent SDK can each manage conversation history, and that affects who must act on the prefix check, the comparison of content preceding returned thinking blocks on models with preserved thinking. When one of the first three manages the history, you have nothing to change. The Claude Agent SDK comes with a condition: nothing needs changing as long as it manages the history and the system prompt you give it stays the same.